**Q: I heard Claude Code can't touch my AWS files on the SSH host. So I can skip file permissions?**

No. In Claude Desktop SSH remote sessions on Amazon Bedrock that use a host profile (Claude Desktop 7.37095.0 or later, Linux or macOS), Claude Code blocks only some writes, through its own check rather than a file permission. Claude can still read the files, and other programs running as the user can change them.

Claude's file-editing tools are blocked for everything under the AWS files' folder, though not for the folders above it. Where Claude Code's sandbox runs, sandboxed shell commands can't write to `config` and `credentials`, but don't depend on that in a session that can write to their folder, such as one opened in the home directory.